**What ships inside the MongoDB (Self-Managed MCP) plugin?**

The "What's included" part of its Claude marketplace listing shows one component named MongoDB, marked "Runs on your computer", and seven skills:

- `mongodb-atlas-stream-processing`, for Atlas Stream Processing workflows
- `mongodb-connection`, for client connection configuration
- `mongodb-mcp-setup`, for configuring key MongoDB MCP server options
- `mongodb-natural-language-querying`, for read-only queries and aggregation pipelines from natural language
- `mongodb-query-optimizer`, for query optimization and indexing
- `mongodb-schema-design`, for schema design patterns and anti-patterns
- `mongodb-search-and-ai`, for Atlas Search, Vector Search and Hybrid Search

The MongoDB (Self-Managed MCP) plugin as a whole connects to a MongoDB deployment through a self-managed MongoDB MCP Server using your connection string.